How does code from GitHub end up inside the container before a Claude Managed Agents (beta) agent takes its first step? The platform clones it while the session initializes, ahead of any agent work. Picture an agent asked to fix a failing test: it opens the source, changes a file, then commits and pushes by issuing `git` commands in its `bash` tool. The session resource that supplies this ready-made clone is the one of type `github_repository`, listed in `resources` when the session is created.